The memory version list in Claude Managed Agents memory stores (public beta) is paginated and ordered newest-first. Each entry is an immutable snapshot of one change to a stored text file. Available filters are `memory_id`, `operation`, `session_id`, `api_key_id`, `created_at_gte`, and `created_at_lte`. Entries carry metadata only unless the call passes `view="full"`, which adds `content`. A Python SDK example that narrows the list to deletions:

```python
for v in client.beta.memory_stores.memory_versions.list(store.id, operation="deleted"):
    print(v.id)
```